**Building an internal troubleshooting page. Need the full set of reasons for a 404 on the Claude organization webhooks API.**

There are five, and they apply to the beta Admin API requests under `/v1/organizations/webhooks`:

1. The request lacks the `anthropic-beta: webhooks-2026-10-07` header.
2. Organization webhooks haven't been turned on for your organization by Anthropic.
3. HIPAA readiness is enabled on the organization, which rules out organization webhooks.
4. The credential is of a kind that these requests don't accept.
5. The `webhook_endpoint_id` in the path belongs to none of your organization's endpoints.

Only the fifth is about a missing endpoint. The others concern the request's header, its credential, or the organization itself, so readers of your page shouldn't conclude from a `404` alone that someone deleted the endpoint.